`Claude PR Steward stopped watching this pull request: this session's spend reached the repository's PR Steward budget` means that the current session of Claude Code's PR Steward hit the spend cap set for the GitHub repository. You can finish the remaining work yourself. To have PR Steward continue instead, add the `claude-pr-steward-watching` label again, which starts a new session.